Clients of the TypeScript email-agent demo (anthropics/claude-agent-sdk-demos) learn which listeners are active through a WebSocket broadcast. A listener is a script that runs on an event such as `email_received`, and its settings are held in a `ListenerConfig` object. The broadcast places an array of these objects in a field named `listeners`:

```typescript
{ type: "listeners_update", listeners: ListenerConfig[] }
```

The demo's Listeners specification names this message type `listeners_update`.